Dana's team runs builds on GitHub Actions and wants pushes to the main branch to receive Claude API access. Her draft condition says only "a push to main", which describes workflows belonging to any GitHub customer.

In the Claude API, a federation rule (created with the beta endpoint `POST /v1/organizations/federation_rules`) that uses a well-known shared issuer must constrain tenant identity. Those issuers are GitHub Actions, GitLab, Buildkite, Terraform Cloud and Google. The rule's `match` can do so in three ways: an identity-bearing claim, a tenant-pinning subject prefix such as `repo:YOUR_ORG/...`, or a CEL condition that references one of those identity claims, such as `claims.repository_owner`. Dana adds claims that identify her repository and its owner:

```json
"match": {
  "claims": {
    "event_name": "push",
    "ref": "refs/heads/main",
    "repository_id": "123456789",
    "repository_owner_id": "987654321"
  }
}
```